"Model IDs and versioning" is a page in the Claude Platform documentation, located at https://platform.claude.com/docs/en/about-claude/models/model-ids-and-versions. It explains how three things work for Claude models: model IDs, aliases, and pinned snapshots. A model ID is the string that identifies a model on a platform; Claude Opus 4.8, for example, is `claude-opus-4-8` on the Claude API and `anthropic.claude-opus-4-8` on Amazon Bedrock.